# Rolling out Claude Code managed settings to an organization

Managed settings are the Claude Code configuration that administrators deploy. This procedure pins sign-in and the model list, then handles a group that needs other values.

**1. Write the JSON.** Leave comments out, since Claude Code doesn't accept them in a settings file, and replace the placeholder UUID with your organization's.

```json
{
  "forceLoginMethod": "claudeai",
  "forceLoginOrgUUID": ["xxxxxxxx-xxxx-xxxx-xxxx-xxxxxxxxxxxx"],
  "availableModels": ["opus", "sonnet"],
  "enforceAvailableModels": true
}
```

The first pair of keys accepts claude.ai logins only, and only those in the listed organization. The second pair restricts which models sessions can use: `availableModels` permits Opus and Sonnet models, and `enforceAvailableModels` holds the Default option to that list as well.

**2. Pick a delivery route.** There are three, and all carry the same JSON:

- a file named `managed-settings.json`
- MDM
- server-managed settings, through the claude.ai console

**3. Check who receives it.** A deployed file applies to every machine or account it reaches.

**4. Handle groups that differ.** Suppose one team should use only Sonnet models while everyone else keeps both. Deploy a different file or profile to that team, with `"availableModels": ["sonnet"]` in its copy. An organization on an Enterprise plan has a second option: give the group its own configuration in server-managed settings.

The values shown are plausible examples and not a recommended policy, so keep the keys that match your requirements and delete the others.